A sales director is pressing a junior in-house lawyer to fire off a stern letter to a distributor this afternoon. The lawyer wonders whether stopping to answer preparation questions is worth the delay.

The demand-intake skill in the litigation-legal plugin of Anthropic's claude-for-legal repository takes a firm position on this. It says: "The drafting is downstream. The value is in the pre-writing — forcing the questions a careless letter skips." The questions it names are leverage, BATNA (the best alternative a side has if the demand is refused), downside tolerance, privilege filters and the actual audience.

Its stated view is that "A demand letter sent without thinking about those is worse than no letter." The lawyer runs `/demand-intake` first, and the answers are saved in `intake.md` for the demand-draft skill to read.